**Some of my older Claude Code sessions in VS Code ended up archived and I never touched them. What's doing that?**

Claude Code 2.1.265 added automatic archiving in VS Code. Sessions that have been inactive for a set period get archived without any action from you.

The period comes from a setting introduced in that release, named "Archive inactive sessions". Its default is 14 days, so with the setting left alone, a session that has been inactive for two weeks is archived automatically. "Archive inactive sessions" is the setting to look at if 14 days doesn't suit the way you return to old work.